**Refused before the approval screen ever loads**

Customers of a résumé-review service click the button to pay with their own Claude account and hit an error page. The server log shows `invalid_scope` from `auth.claude.com`. A recent merge left this value in the config:

```text
org:billing_attribution billing:attribution
```

This is a pushed authorization request for Linked billing, the beta Claude Platform OAuth feature where customers pay through their own Claude organization. The first name is a deprecated scope that must travel alone. Sending it next to `billing:attribution` or `offline_access` produces exactly this error. Send either the deprecated scope by itself or the current ones:

```text
billing:attribution offline_access
```

The same error has other causes. It appears when the app lacks a requested scope, and in the few minutes after the app's scopes change. For the latter, wait and send the request again.